**I want the hill-climbing report to preview a custom artifact type instead of offering a download, but I can't find any frontend code in my claude-api skill folder. Where's the hook?**

The component to change is `ArtifactView`, in `report/frontend/atoms.jsx`. After editing it, rebuild the viewer with `frontend/scripts/build.sh`. You can't find these files because the frontend sources are not extracted with the claude-api skill, so you need those sources before you can make the change.

Check first whether a prebuilt kind already fits your Claude app's output. The full viewer of the `/claude-api hillclimb` workflow renders `image`, `svg`, `html`, `pdf`, `json` and `text`, and it shows anything else as a download chip.